Teachers submit worksheets to a grading tool as PDFs, and the tool should put a red tick beside each answer. Its developer already converts Claude's coordinates correctly for photos and tries to reuse that arithmetic, then cannot find a width and height to feed it.

The arithmetic depends on those numbers. Claude returns pixel positions in the image it processed, and recovering that image's size starts from the pixel dimensions of the upload. With PDF support on the Claude API, pages are rasterized (turned into images) server-side at dimensions the developer doesn't control. Rescaling therefore does not apply to PDF uploads, and returned coordinates can't be reliably mapped onto the page.

The working route is to rasterize each page in the application, resize it to fit the model's resolution tier, send it as an image, and ask explicitly for pixel coordinates. Those coordinates then apply directly to the image sent.